**Decision Guide: Which Zoom Plugin Skill Handles This Request?**

In the partner-built Zoom plugin for Claude (anthropics/knowledge-work-plugins repository), the `zoom-general` skill sorts incoming queries and passes them to specialized skills. The plugin's reference "Interview Answer: Routing with zoom-general" supplies the mapping that this guide turns into questions.

**Is the question about authentication or scopes?** Send it to `zoom-oauth`.

**Does it concern API operations?** Those belong to `zoom-rest-api`.

**Is the developer embedding meetings?** The matching skill is `zoom-meeting-sdk`.

**Is the goal a custom video experience?** That work goes to `zoom-video-sdk`, a different skill from the one for embedded meetings.

**Does the request involve event delivery?** Two skills are listed for this need, and the route leads to either `zoom-webhooks` or `zoom-websockets`.

**Are live media or transcripts required?** Use `zoom-rtms`.

A single request can answer yes to more than one of these questions. A query that covers both scopes and live transcripts, for instance, touches `zoom-oauth` and `zoom-rtms`, and the skills selected form a chain.

**What if the answers are unclear?** The reference gives Claude a specific instruction for this case: "If ambiguous, ask one disambiguation question before locking the chain." The number is one question, and the timing is before the chain of skills is fixed. A query with a clear meaning does not trigger this step, because the instruction applies only when ambiguity is present.